# Troubleshooting with Claude Code: red tests, stack traces, and logs

Claude Code is a coding agent that can read a repository, edit files, and run commands, which lets it move from a symptom to the responsible code. It asks for confirmation ahead of potentially destructive actions. Debugging errors is one of its three activities in the Support and scale stage of the development lifecycle, along with large-scale refactors and monitoring usage and performance.

## Symptom: a test fails and the cause is not obvious

Name the test file. You do not need to identify the faulty source file first.

```
> the tests in tests/auth.test.ts are failing, can you figure out why and fix them
```

Claude Code reads the test file, follows the code path through the modules under test, finds the mismatch, and proposes an edit. Once you approve the change, it runs the test suite again to confirm the fix.

## Symptom: a runtime error with a stack trace

Paste the trace into the prompt.

```
> getting this in production:
TypeError: Cannot read properties of undefined (reading 'sessionId')
    at validateSession (src/auth/session.ts:47)
    at middleware (src/auth/middleware.ts:12)
what's going on?
```

Here Claude Code opens the files that the trace references, `src/auth/session.ts` and `src/auth/middleware.ts`. It explains what is undefined and why, and then proposes a fix.

## Symptom: a failure with no clean stack trace

Paste whatever log output you have. Claude Code reconstructs the failure from that context.